Ravi supports a travel agency's booking tools. One run holds several separate strands, and he wants to see them all, inspect one and then set that one aside.

The beta Bedrock API in the Claude Platform docs calls these strands session threads, and they live under the session's path:

```
GET  /anthropic/v1/sessions/{session_id}/threads
GET  /anthropic/v1/sessions/{session_id}/threads/{thread_id}
POST /anthropic/v1/sessions/{session_id}/threads/{thread_id}/archive
```

He starts with List Session Threads, which needs only the session's ID in the path. Get Session Thread fetches one thread and needs both `{session_id}` and `{thread_id}`. Archive Session Thread is a `POST` to that thread's path with `/archive` added. This differs from Archive Session, at `/anthropic/v1/sessions/{session_id}/archive`, whose path names the whole session and no thread.